**Anthropic's Privacy Center and personal information on a Claude account**

Anthropic's Privacy Center is the place the Claude Help Center names for learning how to access the personal information Anthropic has on an account. The Help Center article "How can I access the personal information that Anthropic has on my account?", dated March 16, 2026, is filed in the Security and compliance collection under Team and Enterprise plans. It contains no steps of its own and refers readers to the Privacy Center for more information.